**Q: I spotted something called Revnu while browsing the Claude marketplace. What is it?**

Revnu is a connector listed in the Claude marketplace at claude.com/marketplace/plugins/revnu. Its listing describes it in one line: "Your AI growth agent for GTM: marketing, sales, SEO, AI search, content, ads and launches." GTM stands for go-to-market. The connector links Claude to Revnu, which the listing presents as an AI growth agent, so that Claude can hand it marketing and sales work. Claude can also read the user's Revnu account through the connector, including leads, pipeline and results. The listing page has an "Add to Claude" link.